**Q: Someone in our kickoff meeting mentioned "champions" for the Cowork launch. Is that just another name for the IT help desk?**

No. In a Claude Cowork rollout, champions are department champions, and their job is to drive adoption from inside each team. A champion program is how the rollout team recruits those people and equips them for the role. For example, a company might have champions in finance, sales, and marketing, each encouraging Cowork use among their own colleagues. Claude Academy's "Set up and govern Cowork" page includes a resource called "Establish champion program" for building one.